The first lookback position in Claude prompt caching is the breakpoint itself, the block carrying `cache_control`. At most 20 positions are checked per breakpoint, and the breakpoint is included in that count. For a breakpoint on block 35, the window runs from block 35 down through block 16. An entry that an earlier request wrote at block 15 is one position beyond the window, so it produces no cache hit from that breakpoint.